A backend developer at an insurance company asks for 90 days of organization-wide Claude activity, ten rows at a time. All 90 rows arrive at once, and his loop for fetching further batches never runs.

His code is not at fault. The Claude API's Get Activity Summaries endpoint currently returns the whole day series, at most 366 entries, in a single page. The `limit` parameter (1-1000, default 100) is accepted but does not yet shorten the series:

```
GET /v1/organizations/analytics/summaries?starting_date=2026-01-01&ending_date=2026-04-01&limit=10
```

The `page` parameter takes an opaque cursor from a previous response's `next_page` field. Since `next_page` is currently always null, there is never a cursor to send. To get fewer rows, he narrows the date range. The endpoint requires a Claude Enterprise plan and an API key with the `read:analytics` scope.